**Q: Which CodeWords tools deal with services? Names, please.**

The CodeWords plugin for Claude lists seven tools on its Claude marketplace page whose names concern services or their implementations:

```
edit_service
deploy_service
validate_service
view_service_code
list_service_implementations
set_active_implementation
list_user_services
```

Three of the names pair an action with a service: `edit_service`, `deploy_service`, and `validate_service`. Two mention implementations, namely `list_service_implementations` and `set_active_implementation`. The remaining two are `view_service_code` and `list_user_services`. These seven sit among the 20 tools that CodeWords lists in total, alongside tools for workflows and user secrets.